The gap-surfacer skill, part of the regulatory-legal plugin in Anthropic's claude-for-legal GitHub repository, tracks open gaps between regulations and company policies, and it contains a consequential-action gate. The gate applies before a gap is closed as resolved and before any output that certifies compliance with a regulatory requirement is produced. Such outputs include an internal attestation, a board report, an audit response and a regulator response. At that point the skill tells Claude to read the `## Who's using this` heading in the plugin's configuration file and check the user's Role:

```
~/.claude/plugins/config/claude-for-legal/regulatory-legal/CLAUDE.md
```